Diego maintains a Claude Code plugin for his newsroom's web team. Since an update, reporters who use it see a warning each time they start Claude Code, and a few have asked him whether the plugin is broken.

The warning concerns the plugin's `agent` setting. Claude Code 2.1.323 (November 12, 2026) deprecated it, which marks the setting as discouraged without removing it. The setting still applies. What changed is that it now produces a warning in three places: at startup, in `claude plugin list` and in `claude plugin validate`.

Diego can see the warning for himself with either command:

```bash
claude plugin list
claude plugin validate
```

He tells the reporters that the plugin's `agent` setting continues to take effect and that the message is a deprecation notice, not a failure.